**Line by line: a Python SDK request that carries `prefix_mismatch_behavior`**

```python
client = anthropic.Anthropic()

response = client.beta.messages.create(
    model="claude-opus-5-6",
    max_tokens=16000,
    thinking={
        "type": "adaptive",
        "block_binding": {"prefix_mismatch_behavior": "drop_block"},
    },
    messages=[
        {"role": "user", "content": "What is the greatest common divisor of 1071 and 462?"}
    ],
    betas=["thinking-binding-controls-2026-08-01"],
)

print(f"Input transformations: {len(response.input_transformations or [])}")
```

Claude Opus 5.6 has preserved thinking, so the Claude API checks every thinking block sent back to it against its prefix: the `system`, `tools` and messages that came before it. The code above decides what happens to a block that fails this prefix check.

**`client.beta.messages.create` and `betas`.** The feature is in beta. The header `thinking-binding-controls-2026-08-01` brings two additions, the request setting `thinking.block_binding.prefix_mismatch_behavior` and the `input_transformations` array on the response.

**`"type": "adaptive"`.** Thinking is on, which the setting requires. Pair the setting with `"disabled"` or `"between_tools"` and any model answers with a 400 error. A helper that builds the `thinking` dictionary should add `block_binding` only when thinking is on.

**`"drop_block"`.** Invalid blocks are discarded and the call succeeds. The effect ends with this call: the next request is judged by its own setting, and blocks that failed remain invalid on each later request that includes them for as long as the change stays in place. To recover a conversation after a 400 error, send the value on that conversation's later requests too.

**The printed count.** This is a first turn with a single user message. No thinking is being returned to Claude, so `input_transformations` is empty and the count is 0.